A Figma URL, a screenshot, text or a prompt can each serve as the specification for a Vaadin Flow (Java) view in which users enter data. Turning such a spec into the layout and visual structure of a form, entity editor or data-entry view is the job of `vaadin-form-layout`, a skill in the Claude marketplace plugin Vaadin Skills.